A greenhouse-monitoring startup has both a command-line tool and an SDK available for Claude Managed Agents, and its developer is unsure which does what. Should the web backend shell out to the terminal whenever a grower asks about a humidity alert?

It should not. The recommended split is CLI for the control plane and SDK for the data plane. The control plane consists of agents (versioned configurations of model, prompt and tools) and environments (templates for container provisioning). These are relatively static, so they live in version-controlled files that `ant apply` syncs, by hand or from CI. The data plane consists of sessions, the stateful interactions with an agent. Sessions are dynamic, and the application drives them through the SDK, here in Python:

```python
session = client.beta.sessions.create(
    agent=AGENT_ID,
    environment_id=ENVIRONMENT_ID,
)
```

Each grower's question becomes a session that the backend starts this way.